Lead optimization, structure-activity relationship (SAR) analysis, and analog searches occupy medicinal chemists, while mechanisms of action, polypharmacology, and off-target effects concern pharmacologists. Virtual screening and machine learning or QSAR models belong to computational biologists and cheminformaticians. Validated targets and hit-to-lead starting points matter to drug discovery scientists, and repurposing opportunities to academic researchers. Competitive intelligence, target tractability, and early ADMET liabilities fall to pharmaceutical project teams. All six audiences are the intended users of Claude's ChEMBL connector, which opens EMBL-EBI's ChEMBL database of bioactive compound data.